**The `groups` claim in Microsoft Entra ID tokens**

The `groups` claim isn't always present in Microsoft Entra ID tokens: it is left out if the person belongs to many groups. A self-hosted Claude Managed Agents server then finds no matching `roles` entry for that person. There are two ways to prevent this. Configure Entra ID to emit only the groups assigned to the application, or assign app roles to people in Entra ID and tell the server to read those in place of groups, in the issuer entry:

```yaml
groups_claim: roles
```